An MCP task, a long job that a Model Context Protocol server runs itself, doesn't normally hold up the main conversation in Claude Code. Claude's tool call returns as soon as the server accepts the job, and Claude carries on with other work. The exception is when you have made Claude wait for the result. While the job runs, Claude Code checks its status to follow it, and the footer displays a count like this one:

```text
1 MCP task
```

MCP tasks require Claude Code v2.1.304 or later.